Rashid maintains an LLM gateway for a data team and keeps posting model IDs in chat so that colleagues can paste them into Claude Code. The gateway already publishes its own list, and he wants the team's model menu to draw on it.

Gateway model discovery does that. With this environment variable set before Claude Code launches, it can fill the `/model` picker from the gateway's `/v1/models` endpoint:

```bash
export CLAUDE_CODE_ENABLE_GATEWAY_MODEL_DISCOVERY=1
```

That leaves a narrow role for `ANTHROPIC_CUSTOM_MODEL_OPTION`, the variable that adds a single custom picker entry by hand. On a gateway deployment, Rashid's team needs it in just two situations: discovery is disabled, or the endpoint's results don't include the model someone wants.